**Can every kind of tool take example inputs, or only the ones I write myself?**

Support is broader than your own tools but doesn't cover everything. In the Claude API, the `input_examples` field, an optional array of sample input objects, works on user-defined tools, meaning those where you supply the `name`, `description` and `input_schema`. It also works on some Anthropic-schema client tools. That second category consists of client tools declared by a date-versioned `type`, with bash and the text editor as examples of the category.

Because only some Anthropic-schema client tools accept the field, check before adding it. The tool reference has a Tool definition properties table, and its `input_examples` row shows which kinds of tools accept examples.